**Can I drop an Excel workbook into a Claude `document` block the way I do with PDFs?**

Not as an .xlsx file. Binary formats such as .xlsx and .docx aren't supported in document blocks, so convert them to text or PDF first.

Plain text files such as .txt, .csv, or .md can be used directly. Upload them to the Files API with the MIME type `text/plain`, then reference them by `file_id`. If you save your sheet as a CSV, the Python SDK upload is:

```python
client = anthropic.Anthropic()

with open("/path/to/sales.csv", "rb") as f:
    file_upload = client.files.upload(file=("sales.csv", f, "text/plain"))
```

Note that the MIME type is `text/plain` even for a .csv file.